**The `spring-ai-mcp-weather` entry for Claude for Desktop**

`spring-ai-mcp-weather` is the name under which the Spring AI Java weather server, a Model Context Protocol (MCP) example using protocol version 2025-11-25, is registered in Claude for Desktop's `claude_desktop_config.json`. The macOS/Linux form is:

```json
{
  "mcpServers": {
    "spring-ai-mcp-weather": {
      "command": "java",
      "args": [
        "-Dspring.ai.mcp.server.stdio=true",
        "-jar",
        "/ABSOLUTE/PATH/TO/PARENT/FOLDER/mcp-weather-stdio-server-0.0.1-SNAPSHOT.jar"
      ]
    }
  }
}
```

The entry tells Claude for Desktop two things: that a server with this name exists, and that it starts by running `java -Dspring.ai.mcp.server.stdio=true -jar` followed by the JAR's absolute path.